**Remote Control changes in Claude Code 2.1.235 and 2.1.236**

Remote Control in Claude Code changed in two consecutive versions. In 2.1.235, the command below began applying the same enterprise-gateway availability check as interactive startup:

```bash
claude rc
```

In 2.1.236, Remote Control began marking a session offline within seconds when the CLI exits or its terminal closes.